Shopping by Supraise, a plugin for Claude, answers a request for a product or a gift idea with real products gathered in one search. Claude displays the results as product cards directly in the chat. The cards carry photos, the prices from each seller, ratings and a short summary of the item.